"Do not rely on memory from earlier in the conversation" is the instruction Claude receives just before drafting a team's practice profile. Any documents shared in Parts 2, 3 and 4 of the interview are to be read again: signed agreements, templates, the escalation matrix and the playbook. The profile is then worded in the team's language wherever possible, since team members will read and edit it as a description of themselves and not as a config file. These writing rules belong to the cold-start-interview skill in the commercial-legal plugin of Anthropic's claude-for-legal repository.